After a long planning meeting, the communications coordinator at a community theater has a transcript, a page of rough notes and last week's blog post about the new season. All of it needs to become announcements for the theater's different social accounts, and rewriting the same news for each one takes her an afternoon.

With the Buffer plugin from the Claude Marketplace connected, she can hand that work to Claude. Buffer is a tool for planning, scheduling and analyzing social media posts, and its listing says a user can ask Claude to turn notes, docs, blog posts and meeting transcripts into posts for each channel. She gives Claude the transcript, notes and blog post and asks for a post for every channel in the theater's Buffer account. Once connected, Claude can work across all of those channels.